Rosa, a backend developer, asked Claude Code to run a slow migration script and noticed halfway through that it targeted the wrong folder. Her habit is to close the whole terminal window, which ends everything.

Claude Code's interactive mode has a gentler key. `Ctrl+C` interrupts whatever operation is running. When nothing is running, it behaves differently: one press clears the text in the prompt input, and a second press exits Claude Code.

To leave the session deliberately, Rosa can use `Ctrl+D`. The first press displays a confirmation hint, and she must press it again within 800ms to exit. There is one exception. If the prompt holds text, `Ctrl+D` does not start the exit; it deletes the character after the cursor. Keyboard shortcuts may vary by platform and terminal.